**People keep saying "just quantize your embeddings." What does that mean, how much does it save, and can I do it with any Voyage AI model?**

Quantization converts high-precision values, such as 32-bit single-precision floating-point numbers, into lower-precision formats. Moving to 8-bit integers reduces storage, memory and costs by 4x, and moving to 1-bit binary values reduces them by 32x. With Voyage AI you request it by naming the output data type in the `output_dtype` parameter.

It is limited to supported models, so confirm that your model accepts the data type you want in the Atlas Embedding and Reranking API reference before designing the index for your Claude app. The default `float` output remains the option with the highest precision and retrieval accuracy.